**Q: I'm new to the browser tools in the Claude Messages API. Is there some way to just put the cursor over a spot on the page and not press anything?**

The tool for that is `mouse_move`. It moves the pointer to a viewport coordinate without clicking. A viewport coordinate is a point in the browser viewport, given in pixels in the same frame as a full-viewport screenshot.

A call to this tool is a `BrowserMouseMoveToolUseBlock`. Its `name` is `"mouse_move"`, its `toolset_name` is `"browser"`, and its `input` has the type `BrowserMouseMoveInput`. Clicking is handled by other tools in the same toolset, such as `left_click` and `middle_click`, each of which clicks at a coordinate or on an element by reference.